A legal operations manager evaluating tools for her firm asks a practical question: when a lawyer tells Claude to change the client being worked on, does it edit files silently? The matter-workspace skill in the employment-legal plugin of Anthropic's claude-for-legal repository lays out an order of steps that answers this. Claude is first to read `~/.claude/plugins/config/claude-for-legal/employment-legal/CLAUDE.md`, the practice-level configuration, and confirm that its `## Matter workspaces` section is populated. Next it dispatches on the first token of `$ARGUMENTS`, the text typed after the command, so the first word picks the action: `new`, `list`, `switch`, `close` or `none`. The last instruction reads "Show the user what changed and confirm before writing." A lawyer who types `/employment-legal:matter-workspace switch zenith-renewal` should therefore be shown the change and asked to confirm before the file is edited.